Resolume Wire 7.26 is the minimum version needed for the Claude marketplace plugin that puts Wire under an AI assistant's real-time control. On that version or a later one, a user can build node-based patches and manage them through natural language, as the plugin's listing describes it. The plugin with this requirement and these capabilities is the Resolume Wire MCP Server.